Attaching a customer's bucket has a lasting effect: once an attach first succeeds, that bucket is tied to the company's Anthropic organization. Under Enterprise Frontier Safeguards on Claude Platform, the workspace linked to the customer uses this single bucket in two places. Someone working in the Claude Console selects it for both storage settings while creating the workspace, and someone calling the Admin API supplies it in both `safeguards_storage` and `transcripts_storage`. While the beta lasts, check with the Anthropic account team before the attach.